Don't state in the Verification Portal, or tell your Anthropic account team, that your existing organization is free of protected health information (PHI) if your company has both Legacy Zero Data Retention (ZDR) and a Business Associate Agreement (BAA) with Anthropic. With that combination, the current organization is the wrong place to proceed. A new organization is where the company uses Enterprise Frontier Safeguards (EFS), including the beta offering of EFS to the customers it serves with Claude.